**Q: Experienced counsel here. How far can I lean on the authorities cited in a claude-for-legal marketing review, and does it tell me what evidence is missing?**

The output of Anthropic's marketing-claims-review skill (product-legal plugin) addresses both. A "Substantiation needed before ship" table lists each claim, the type of data needed and who should supply it: the PM, the data team or engineering.

A citation check then warns that any FTC rules, NAD decisions, state UDAP statutes, sector regulations or platform policies cited were generated by an AI model and have not been verified against a primary source. Before relying on a rule to clear or reject copy, verify its accuracy and current effective date in a legal research tool such as Westlaw or CourtListener. Citations tagged `verify` carry higher fabrication risk and should be checked first.